**Q: Linkly connector for Claude: which tools handle the links themselves?**

Seven tools in the connector for Linkly, a link-management and analytics platform, deal with links. For creating, fetching, updating and deleting a link, the connector has `create_link`, `get_link`, `update_link` and `delete_link`. A batch deletion tool, `batchDeleteLinks`, sits alongside them. For finding links, the connector offers `list_links` and `search_links`. Note the spelling of `batchDeleteLinks`, which is written in camel case, while the other six names use lowercase words joined by underscores. These tools support creating branded short links and looking up or searching links in the user's authenticated Linkly workspace.